**Timeline of one call to `provisionUserWithMeetingSafe`**

`provisionUserWithMeetingSafe` is the error recovery example in "User and Meeting Creation Chain", a guide in the partner-built Zoom plugin (GitHub repository anthropics/knowledge-work-plugins). It creates a Zoom user, creates a meeting for that user, and rolls back, meaning it deletes the new user, under a specific condition.

**Start.** The function fetches an access token and sets `createdUser` to `null`. The guide's best practices say that tokens are valid for 1 hour and recommend caching them.

```javascript
const accessToken = await getAccessToken();
let createdUser = null;
```

**User creation, then meeting creation.** Inside a try block, the two calls run in order. When both succeed, the function returns `success: true` with the user and the meeting.

```javascript
createdUser = await createUserAutoActivate(userInfo, accessToken);
const meeting = await createMeetingForUser(createdUser.id, meetingInfo, accessToken);
return { success: true, user: createdUser, meeting };
```

**Failure.** An error from either call moves control to the catch block. A 404 Not Found during provisioning, for instance, means that the user is not active or not found, and the guide's fix is to wait for activation or verify the user ID.

**Rollback check.** Deletion happens only if a user was created and the error message includes the word "meeting". An error message without that word leaves the user in place.

```javascript
if (createdUser && error.message.includes('meeting')) {
  console.log(`Rolling back: deleting user ${createdUser.id}`);
  try {
    await deleteUser(createdUser.id, accessToken);
  } catch (deleteError) {
    console.error('Rollback failed:', deleteError.message);
  }
}

throw error;
```

**End.** The last line rethrows the original error whether the rollback succeeded, failed or never ran. A failed deletion is caught by the inner try/catch and shows up only as the logged "Rollback failed" message.